**How closely should I check what Claude posts in Slack before I use it?**

Match the effort to what's at stake. With Claude Tag, which is Claude working in your Slack workspace, you should read the work before using it, but not every result needs the same attention. A summary can be skimmed. Anything headed to a customer, or anything that changes a system, deserves a careful read. When a result needs checking, reply in the same thread and ask Claude to show its work. Claude reads every reply in a thread it is already in, so that request reaches it without a new `@Claude` mention.